The information that gives finance customers an edge usually sits in unstructured, proprietary documents, which have been harder to analyze at scale than the structured, quantitative data finance already models well. One example is a data room holding thousands of documents, where signal must be found and cited for an investment memo. Another is a credit deal whose agreement, amendments and side letters each run hundreds of dense pages and together contain the covenant package of financial terms and operating restrictions. To make this qualitative work systematic, Hebbia built its Matrix product, as described on claude.com in July 2026.